To see what an approval policy would decide on real GitHub pull requests while its check normally still counts as passing, a team runs Claude Approvals in observe mode. Claude Approvals reports who still has to approve, following the policy file `.claude/approvals.yml`. Each of its two starter policies already contains the line that selects this mode, so copying either one begins there:

```yaml
version: 1
mode: observe
```